**Q: I assumed the Zoom RTMS SDK listens for webhooks on `/webhook` out of the box. Is that the default path?**

No. For the SDK of Zoom Realtime Media Streams (RTMS), the default path is `/`. The value `/webhook` appears as the example setting in the `zoom-rtms` skill of the partner-built Zoom plugin, so you get it only by setting the variable yourself. Two optional environment variables configure the webhook server: `ZM_RTMS_PATH` sets the path, and `ZM_RTMS_PORT` sets the port, which defaults to 8080.

```bash
ZM_RTMS_PORT=8080                      # Default: 8080
ZM_RTMS_PATH=/webhook                  # Default: /
```

With both left unset, the server uses port 8080 and the root path.